**Q: My project settings live in `.claude/settings.json`. If I put `Edit(/docs/**)` there, I assume Claude Code resolves it next to that file, in `.claude/docs/`?**

No. In Claude Code project settings, `Edit(/docs/**)` matches edits in `<primary working directory>/docs/`. The rule doesn't refer to `<primary working directory>/.claude/docs/`, even though the settings file sits inside `.claude`, and it doesn't refer to `/docs/` at the filesystem root either.

```json
{
  "permissions": {
    "allow": ["Edit(/docs/**)"]
  }
}
```

The single slash means "relative to the settings source", and for project settings that anchor is the session's primary working directory. If you did want the root-level `/docs/` folder, the absolute form with two slashes, `Edit(//docs/**)`, is the one to write.